**Decision guide: does What If the Tactician Built This fit the situation?**

What If the Tactician Built This is a Claude marketplace plugin with one skill, `what-if-the-tactician-built-this`. Four questions help match it to a problem.

**1. Can the other party answer back?** The skill is meant for negotiation strategy in which a counterparty, the person or organization across the table, can respond. A problem with no responding party falls outside that stated use.

**2. Is there a clock?** The skill's description pairs the first condition with a second: a deadline constrains the next move.

**3. Does the case resemble the named examples?** Among the situations that the description gives for loading the skill are a renewal ultimatum and a major customer threatening to leave over price.

**4. Is an ordered plan wanted?** The plugin gives a review when the user asks to have the Tactician take a look. According to the marketplace listing, that review handles execution in three ways:

- Reversible steps come first, and the risky step is rehearsed.
- When a party will not move, the loop is changed.
- The exact execution is laid out, along with the point where a specialist takes over.

For anyone weighing where the plugin comes from, the claude.com listing credits Lex from SigmaStudioz as the maker. It places the developer in the Verified tier, a label meaning that Anthropic has verified the developer's identity.